Overnight, a bakery's cold-room monitor lets Claude call a tool that reads the thermometer and takes a camera shot of the proofing dough. The developer currently appends the encoded picture to the end of the result string, as if it were more text.

The Claude API takes a picture as its own `image` block inside the `content` list of the `tool_result`, next to any `text` blocks. For a JPEG, the block's `source` object has `type` set to `base64`, `media_type` set to `image/jpeg`, and the encoded bytes in `data`:

```json
{
  "type": "tool_result",
  "tool_use_id": "toolu_01A09q90qw90lq917835lq9",
  "content": [
    { "type": "text", "text": "15 degrees" },
    {
      "type": "image",
      "source": {
        "type": "base64",
        "media_type": "image/jpeg",
        "data": "/9j/4AAQSkZJRg..."
      }
    }
  ]
}
```

This block is sent in a `user` message, with `tool_use_id` matching Claude's call.